**Q: My dashboard converts null to 0 for the connector auth counts. Safe?**

No, null and 0 mean different things in the Claude API's beta Get Connector Usage endpoint (`GET /v1/organizations/analytics/connectors`, Claude Enterprise, `read:analytics` scope). `managed_auth_distinct_user_count` (organization-managed credentials) and `individual_auth_distinct_user_count` (users' own credentials) are null, never 0, when:

- managed-auth reporting is not enabled for the organization
- the value cannot be attributed to the row
- no credentialed requests and no managed-token mint events (a managed credential being provisioned for a user's use of the connector) were observed that day
- the day predates 2026-07-01, as the data is forward-only with no backfill

When credentialed requests or mint events were observed and attributed, both fields populate, and a bucket with no users reports 0.